**Using your claude.ai tools in Claude Code without setting them up twice**

Busisiwe Kamara linked her project tracker to claude.ai last month for planning chats. Today she wants Claude Code to read a ticket from that tracker, and she assumes she needs to configure it all over again in the terminal.

She doesn't. MCP servers added in claude.ai are called connectors, and Claude Code picks them up automatically when its active authentication method is a claude.ai subscription login. Busisiwe signed in that way, so at the Claude Code prompt she types:

```text
/mcp
```

Her tracker is in the list, with an indicator showing that it comes from claude.ai, and she can manage it from the same panel.

The condition matters: connectors are fetched only under the subscription login. If another credential such as `ANTHROPIC_API_KEY` were active, they wouldn't load.